**Which built-in Claude tools need handler code on my side?**

*I'm estimating work for a Go service that would enable web search, code execution, bash and the text editor. Which of the four do we have to implement?*

Two of them. All four are Anthropic-defined tools on the Claude API, but they differ in where they run. Web search and code execution are server-executed, so your service doesn't carry out those calls. Bash and text editor are client-executed: Claude returns a `tool_use` block, and your application handles it locally by running the command or making the edit.

Plan for a tool loop around bash and the text editor, then. In the Anthropic Go SDK, that loop builds each result with `anthropic.NewToolResultBlock(id, content, isError)` and returns the results in a user turn through `anthropic.NewUserMessage(blocks...)`.